**Speaking with Claude in a language other than English**

Holding a spoken conversation with Claude in a non-English language does not require a paid plan or a particular app. Many languages are supported for Free and paid users alike, whether they use the mobile app, the desktop app, or the web. The condition to keep in mind is that non-English support has beta status. This multilingual capability is part of Claude voice mode, where the user speaks and Claude speaks back.